Suppose two employees of the same customer company send prompts through your product. Their Claude API requests carry the same user profile ID, since that user profile represents the company rather than either person. To identify the individual behind a request as well, you can add an identifier for them to the Messages request's own `metadata` object, leaving the user profile's `metadata` field out of it. The field for this is `metadata.user_id`, and it is optional.